**Q: We've had Claude extract rules and write some skills specific to our codebase for a modernization. I figure our domain experts ought to check those before the rest of the pipeline builds on them. Is that the advice?**

Yes. Anthropic's guide "How to prepare for AI-driven code modernization projects" advises having subject-matter experts (SMEs) review Claude's work as needed, including codebase-specific skills or extracted rules, before anything downstream relies on it. Their role continues as the agentic workflow is refined on small parts of the codebase. In those trials the SMEs look at three things: the changes the workflow produces, the process the agents followed, and the evidence that the certificate was met. The certificate is the set of conditions a change must satisfy to count as correct.